**Q: A colleague told me an MCPB manifest won't accept keys I make up myself. Is that right, and can my editor warn me about them?**

Your colleague is right. Version 0.4 of the manifest schema for MCPB, the bundle format that packages a local stdio MCP server with its runtime, uses `additionalProperties: false`. Unknown keys are therefore rejected, and a misspelled field name counts as unknown. To have your editor validate the manifest, add a `"$schema"` key that points at the v0.4 schema file:

```json
"$schema": "https://raw.githubusercontent.com/anthropics/mcpb/main/schemas/mcpb-manifest-v0.4.schema.json"
```

The `build-mcpb` skill in the `mcp-server-dev` plugin puts this line first in its minimal valid manifest.